A systems engineer at an architecture practice finds that one site was filed beneath the wrong larger site and needs to move it. The Zoom Rooms API has a dedicated operation, "Change the assigned parent location", with the operation ID `changeParentLocation`. It appears under the Zoom Rooms Location tag in the Zoom plugin's `rooms.md`, in the anthropics/knowledge-work-plugins repository.

```
PUT https://api.zoom.us/v2/rooms/locations/{locationId}/location
```

A similar-looking path does a different job: `PUT /rooms/{roomId}/location` (`changeZRLocation`) changes a Zoom Room's location. The engineer is changing the parent of a location, so the path with `{locationId}` is the right one. Before implementing the call, he checks its Zoom API Hub operation page for the exact scopes, as the reference advises.